For a large volume of Claude requests that can run asynchronously, there is a way to pay half the standard Claude API cost: submit them through the Message Batches API. Its beta period began on October 8, 2024. Developers have been able to use it with no beta header from December 17, 2024 onward.